**A registry value that keeps coming back**

While tidying a test PC, Rafael finds a `claude.exe` registry value that he never created. He deletes it, restarts the machine, and finds it there again.

The value excludes the app from Windows Error Reporting, which can dump an app's memory after a crash. Claude Desktop on third-party (3P) can write the value itself, under `HKCU` and, with the `.msix` package, under `HKLM`. A deleted value that the app writes returns when the app or its Windows service next starts. Uninstalling the app leaves the values in place.

Finding it on one PC doesn't prove that every PC has it. To be sure that a device has the value, Rafael sets it himself in an elevated PowerShell window:

```powershell
reg add "HKLM\SOFTWARE\Microsoft\Windows\Windows Error Reporting\ExcludedApplications" /v claude.exe /t REG_DWORD /d 1 /f /reg:64
```